**Friends who only say "looks good"**

Andre, a physics PhD candidate applying to consulting firms, shows his practice recommendations to his roommates, who approve of everything. His latest draft is unpolished, and he assumes it isn't ready for a serious critic.

Claude can serve as that critic. In Claude Academy's case practice example, Claude offers senior partner-level feedback on a written case recommendation even if it is rough, covering both the analytical approach and the strategic reasoning. It says it will look for five things: analytical rigor, logical structure, data usage, strategic insight, and practical implementability.

Andre uploads the case and tells Claude at the start that he wants a review like a senior partner's: numbers checked, logic evaluated, and specific improvements named. After working through his analysis, he shares the draft as it stands.